Before staff send their first Claude requests from a new organization, two things deserve a check. One is payment: without its own credits or a contract, the organization can't send requests. The other matters only to companies using US-only inference, which should confirm the setting on every workspace there. These checks apply to an internal organization created in the Verification Portal for the Enterprise Frontier Safeguards (EFS) beta.